**How to inspect an existing Anthropic telemetry destination with Terraform**

An Anthropic telemetry destination is an OpenTelemetry export target: an OTLP/HTTP endpoint together with the headers sent on each delivery, the content of the exported spans and the workspaces covered. The `anthropic_telemetry_destination` data source in Anthropic's Terraform provider (`anthropics/anthropic`, public beta) reads one.

1. Find the destination's ID, which begins with `tdst_`, and pass it as `destination_id`. No other argument is required, and all remaining attributes are read-only.

```hcl
data "anthropic_telemetry_destination" "example" {
  destination_id = "tdst_..."
}

output "endpoint_url" {
  value = data.anthropic_telemetry_destination.example.endpoint_url
}

output "header_names" {
  value = data.anthropic_telemetry_destination.example.header_names
}
```

2. Check where spans are going. The `endpoint_url` output is the base URL exactly as registered. Unless `traces.endpoint_url` is set, the API adds the path for the signal, `/v1/traces` for example, when it delivers.

3. Confirm which headers are registered. The `header_names` output is a list of strings with the names alone. Header values are write-only, so the data source never returns them.

4. Look at recent results under `delivery_health.traces`, which reports on the most recent deliveries of spans. Its `last_success_at` gives the time of the latest successful delivery and is null if none has succeeded yet. Its `last_error` describes the latest failed delivery and is null if none has failed yet, while `last_error_at` gives the time of that failure and stays null until a delivery first fails.